**Where in an agent loop is it legal to trigger compaction?**

*My loop goes: call Claude, run tools, send results, repeat. I want one hook for compaction.*

Put the hook after the tool results have been sent. On-demand compaction (Claude API beta `compact-2026-09-04`, requested with `"compaction": {"type": "summarize"}`) rejects a request whose last assistant turn is still waiting on a tool result. The moment between Claude asking for a tool and your code answering it is therefore off limits. Send the results in a normal request first. Then build the compaction request from exactly the `messages` of a request already sent in which no tool call is left unanswered, and your loop can keep running against the full history meanwhile.